Any person using the Claude Agent SDK's Simple Chat App demo can get at any chat in it, since nothing in `simple-chatapp` establishes who a user is or which chats that user may see. A developer who builds a production app from this example in anthropics/claude-agent-sdk-demos closes the gap by adding user authentication and authorization.